**Q: Can the Zoom Contact Center API tell me which teams sit above or below a team? And is there a call for moving one?**

Three operations cover this in the endpoint inventory that the Zoom plugin in Anthropic's knowledge-work-plugins repository provides. To see the teams below a team, call GET `/contact_center/teams/{teamId}/children`, which lists its child teams (operation ID `getTeamChildTeams`). To look upward, call GET `/contact_center/teams/{teamId}/parents`, which lists its parent teams (`getTeamParentTeams`).

Moving a team has its own endpoint: PATCH `/contact_center/teams/{teamId}/move`, with the operation ID `moveTeam`. All three belong to the Teams tag, take the team's ID in `{teamId}` and are relative to the base URL `https://api.zoom.us/v2`.